Nadia, who writes tools for a city library, has a running session with a hosted agent and wants to ask it which notes are still to do, then watch what it does in response. She is looking for one call that takes a question and returns an answer.

Claude Managed Agents works through events. With the Anthropic Python SDK's beta surface, she opens the session's event stream first, sends a `user.message` event from inside the `with` block, and then iterates over the stream. The message's `content` is a list of blocks, here a single text block.

```python
question = "List every note tagged 'todo'."
with client.beta.sessions.events.stream(session.id) as stream:
    client.beta.sessions.events.send(
        session_id=session.id,
        events=[{"type": "user.message", "content": [{"type": "text", "text": question}]}],
    )
    for ev in stream:
        print(ev.type)
        if ev.type == "session.status_idle" and ev.stop_reason and ev.stop_reason.type == "end_turn":
            break
```

If her agent has custom tools, the loop must also answer `requires_action` pauses.